**What Skills Are in the Claude Apps**

A Skill is a folder of instructions, scripts, and resources that Claude loads dynamically to do better on a specialized task. It works as an expertise package: it teaches Claude how to complete a specific kind of task in a repeatable way.

Skills fall into two categories, distinguished by who makes them.

*Anthropic Skills* are created, tested, and maintained by Anthropic. They include enhanced document creation for Excel, Word, PowerPoint, and PDF files. Anyone who has asked Claude for a spreadsheet, a presentation, a Word document, or a PDF has already seen them at work, because these Skills power Claude's file creation behind the scenes.

*Custom Skills* come from an individual user or from that user's organization, and they cover specialized workflows and domain-specific tasks. One might apply a company's brand guidelines to presentations, and another might structure meeting notes in a specific format. A custom Skill can also codify a whole workflow, such as a quarterly variance analysis methodology or a compliance checklist, so that Claude follows the same steps every time.

Neither category needs manual triggering. Claude reads the request and selects a relevant Skill automatically, whether that Skill is built in or a custom one that the user has saved. The prompt "Create an Excel spreadsheet tracking monthly expenses with formulas for totals" is enough to invoke a Skill. While Claude works, the Skill is mentioned in its chain of thought.

Skills are available on all Claude plans, provided that Code execution and file creation is enabled.